Trading one fixed palette for another is the usual outcome when Claude Sonnet 5 receives vague design feedback such as "make it clean and minimal" or "don't use that color." Real variety needs a different kind of prompt. A developer can describe the wanted design in concrete terms, since Claude Sonnet 5 follows explicit specs precisely, or can ask for proposed directions ahead of implementation. Those two methods, specifying an alternative and proposing options first, are the ones that work reliably.